# Case study: surprises in a streamed fallback

A team streams Claude API responses with server-side fallback, the beta (header `server-side-fallback-2026-07-01`) in which the `fallbacks` field names models that take over after a safety classifier refusal. Testing turned up five behaviors, all of them expected.

The first was length. A stream delivered more output than the request's `max_tokens`. That limit applies to each attempt's own output, so a refused partial answer plus the fallback answer can exceed it. Every attempt is assembled from the original request and its own entry, with `messages`, `system`, `tools` and `tool_choice` unchanged and nothing inherited from an earlier attempt.

The second was a JSON parse failure with structured outputs. After a refusal partway through the stream, unfinished JSON had arrived ahead of the `fallback` block. The team changed its parser to read the last `text` block.

Repeated text came third. With Resumable Messages, the fallback model restarts the interrupted text instead of continuing it. The team also learned that a request resuming after `max_tokens` or the server timeout gets no fallback at all.

Fourth, a tool runner stream failed after a fallback. The tool runner supports `fallbacks` in non-streaming use, so the team turned streaming off for that path.

The last surprise involved message threads. A turn that the fallback model had written was absent from the thread, because such turns aren't stored. The team also made the field consistent, since a thread must carry `fallbacks` on every request or on none, and noted that within threads the API might skip a fallback model.